**Two Kinds of Defensibility at the Scale Stage**

Anthropic's guide "The Founder's Playbook: Building an AI-Native Startup" describes the Scale stage as the period when a startup moves from thousands of users to millions and from one market to many. For this stage it separates two defenses that are easy to confuse. Compounding data network effects make a product harder to replicate. User workflow lock-in makes a product harder to leave.

Workflow lock-in, in the playbook's account, is a function of time. The longer users run a product inside their daily operations, the more deeply it becomes embedded in how they work. They build automations on top of it, train people to use it, and connect it to their data sources and other tools. Their prompts, refined workflows and standardized outputs take shape around what the product does and how it does it. Once that has happened, the guide says, switching "goes from product decision to full scale operational project."

A startup can encourage this by offering integrations. The playbook reasons that each added integration gives customers more surface area for constructing workflows that rely on the product. It names Claude Code as the tool that helps founders quickly spin up native integrations with the data pipelines, project management tools and other systems their target users depend on.

Beyond native integrations lies what the guide calls "the deepest form of lock-in": customers who build on top of the product instead of only using it. Anthropic says Claude Code can build the APIs, webhooks and SDKs that make this possible.